# Questions about running org-plugins on a mixed macOS, Windows, and Linux fleet

These answers concern Claude Desktop on 3P and its organization plugins directory, the system-wide folder that it loads plugins from.

**Where does the folder go?**
Macs use `/Library/Application Support/Claude/org-plugins/`. Windows devices use `C:\Program Files\Claude\org-plugins\`. Linux devices use `/etc/claude-desktop/org-plugins/`, which applies to Claude Desktop 18.35363.0 or later.

**Can the Windows copy live in `ProgramData`?**
No. Claude Desktop reads from `Program Files` so that only administrators can create or modify the directory. If the directory exists, Claude Desktop treats it as provisioned by an admin, which is why write access matters on every platform.

**What permissions does macOS need?**
`root` owns the `org-plugins` directory, all of its contents, and the parent `Claude` folder. Neither group nor others may write to any of them.

**How does Linux differ?**
Ownership follows the same pattern, with `root` owning the directory, its contents, and `/etc/claude-desktop`. Group and others can read but can't write. Use `755` on folders and on the programs and scripts that a plugin runs, and `644` on remaining files. This command creates both folders:

```bash
sudo install -d -m 755 /etc/claude-desktop /etc/claude-desktop/org-plugins
```

**A developer sees the plugin in the Claude tab, but its slash commands are missing in a Code session. Are the permissions wrong?**
That behavior is expected. Directory plugins are available in the Claude tab, and Code sessions don't load their skills, commands, sub-agents, or hooks. A plugin that has to reach Code sessions should be delivered through a plugin marketplace.